The Code with Claude session "Beyond the basics with Claude Code" is built around four mechanics. The first is CLAUDE.md done well. The second is wiring tools in with MCP. The third is packaging team knowledge as skills, and the fourth is using auto mode safely. Its description presents these four as the things that separate basic Claude Code use from real leverage.